**Q: My plan is to set up embeddings and vector search first, since that's surely more accurate than letting the agent grep through files. Does Anthropic agree?**

Anthropic recommends the reverse order. That approach is semantic search: chunking the relevant context, embedding the chunks as vectors, and querying those vectors for concepts. In its September 29, 2025 article on the Claude Agent SDK, Anthropic says semantic search is usually faster than agentic search, but less accurate, more difficult to maintain and less transparent. Agentic search is the method where Claude explores files itself with bash scripts like `grep` and `tail`. Anthropic suggests starting with agentic search and adding semantic search only if you need faster results or more variations.